A replacement certificate authority (CA) that you supply for a Helm install of a Claude Enterprise MCP tunnel goes into its own, newly named Secret in every cluster. Run the command where the new certificate and key files sit:

```bash
kubectl -n mcp-tunnel create secret generic <new-name> \
  --from-file=ca.crt --from-file=ca.key
```

Write down the previous Secret's name before changing the configuration, since going back and final cleanup both use it. Both reading that old name and entering the new one happen in the Helm value `certificates.caSecret`.